Code that finds the directory sync control by searching for the text "Directory sync (SCIM)" may break later, since Claude Platform's Compliance API treats that label as English display text that can be reworded. The same caveat covers the current and recommended values in Security posture results (`current_value`, `desired_state`) as well as the label in `display_name`. What stays fixed, over time and for every organization, is the control's `id`, here `directory_sync_enabled`.